**Questions and Answers: The Airbnb Search & Listings Extension for Claude**

*What is it, and where is it listed?*
Airbnb Search & Listings appears among the plugins in the Claude marketplace on claude.com, where its page carries an "Add to Claude" link. It is described there as a Desktop Extension for searching Airbnb listings with advanced filtering and for getting detailed information about properties.

*How many tools does it provide?*
There are two. Their exact names are `airbnb_search` and `airbnb_listing_details`, written in lowercase with underscores. The names echo the two halves of the extension's title and its two stated purposes, searching and retrieving property details.

*How does it treat robots.txt?*
A robots.txt file is where a website sets out rules for automated visitors. The marketplace description of Airbnb Search & Listings addresses this directly: "Respects robots.txt by default with option to override for testing purposes." Unless someone changes the setting, then, the extension honors robots.txt.

*Can that default be switched off?*
Yes, an override option is offered. The stated reason for it is testing, and testing is the only purpose that the description attaches to it.

*Does a person have to turn on robots.txt compliance?*
No. Respecting robots.txt is the default behavior of Airbnb Search & Listings, and the override is the optional departure from it.